**Q: I'm going through the Research Desk workshop and expected to write the fan-out across analysts myself. That's one of the TODOs, right?**

No, that part is provided. In the app for Anthropic's Research Desk workshop on Claude Managed Agents (anthropics/cwc-workshops), the bounded fan-out in `analyzeMany` ships already implemented instead of being left as a numbered `TODO(workshop-N)` stub.

The workshop gives a practical reason: it is plumbing that the app's Scorecards tab needs from Act 3 onward. The guide suggests reading `analyzeMany` when you get to Act 5, "Talk to the head of research." What you write yourself in that act is TODO 7 in `src/lib/orchestrator.ts`, which answers the head of research's dispatch tool call.